Lower effort levels on Claude Sonnet 5.5 affect how agentic work gets finished, in addition to how much the model thinks. At `low`, the model keeps its thinking brief and can skip the step of verifying a change it made. At both `low` and `medium`, long agentic tasks carry a further effect: the model is more likely to stop and check in with the user before the work is complete.